Two Kubernetes namespaces receive key material when you install the egress gateway for self-hosted Claude Managed Agents. A P-384 certificate authority, generated with OpenSSL 3.0 or newer, goes into `cma` as a TLS Secret and into `cma-server` as a ConfigMap under the key `ca.crt`, both named `cma-egress-ca`. One value from `openssl rand -hex 32` goes into each namespace as Secret `cma-egress-gateway-key`, key `gateway-key`. Before that, push the `cma-egress` image, using your deployment's `PLATFORM`, `REGISTRY`, and `TAG` variables:

```bash
docker buildx build --platform "$PLATFORM" -f kubernetes/egress/Dockerfile -t "$REGISTRY/cma-egress:$TAG" --push .
```